Some regressions in an agent system are monitored in reports and not through an eval task. Input tokens per task and the by-agent table of `compare.py` reveal a main agent taking in context a subagent formerly kept, or carrying a longer prompt and tool list. The "Paths that changed" output of the same script reveals unrelated tasks passing through an extra agent after the main agent's prompt or tools were edited. Both are possible after any change. Anthropic's single-agent-loop-kit break map calls them cost creep and route drift.